**Reporting a failed custom tool call to a managed agent: which event and fields?**

*My own code runs an inventory lookup for the agent, and sometimes the lookup fails. Is there a special error event?*

Success and failure use the same event. In Claude Managed Agents (beta), a custom tool's result goes back to the session as `user.custom_tool_result`. It carries `custom_tool_use_id`, which identifies the tool use you are answering, a `content` array with the result, and an `is_error` boolean. For a failed lookup, set the boolean to `true`:

```json
{
  "type": "user.custom_tool_result",
  "custom_tool_use_id": "sevt_abc123",
  "content": [{ "type": "text", "text": "Inventory lookup timed out" }],
  "is_error": true
}
```

A successful call sends its data in `content` with `"is_error": false`. Place the event in the `events` array of a SendEvents request. Tool-result events are not accepted in `initial_events` at session creation.